# Decision guide: extending the Sentry triage quickstart

The Sentry triage quickstart in the GitHub repository anthropics/claude-quickstarts (`managed-agents/sentry`) sets up a scheduled Claude Managed Agent that reads Sentry issues and produces `TRIAGE_REPORT.md`. Two decisions come up once it works, and the production notes in its `skill.md` take a position on each.

## Should the agent's Sentry grant be widened?

The grant means the permissions approved on Sentry's OAuth consent screen. The quickstart approves only **Inspect Issues & Events** and **Seer**, and the notes say to keep the grant read-only. They compare the worst outcome of a prompt injection, meaning hostile instructions planted in text the agent reads, here an issue title.

| Grant | What an injection in an issue title could do |
|---|---|
| Read-only | At worst, read what the on-call engineer could |
| With **Triage Issues** approved | Resolve or reassign issues |

Approving **Triage Issues** therefore moves the exposure from reading data to changing issues.

## Does the report need to reach people automatically?

If someone is content to fetch the report, the default is enough: it lands in the session's files, not in an inbox. If the team wants it delivered, the notes lay out three steps, which are to register a `session.status_idled` webhook, download the report, and post it to Slack.

For the webhook itself, the notes refer readers to another Managed Agents quickstart in the same repository. The sibling directory `../slack` has the webhook pattern to follow when sending the triage report to Slack.